**A conversation about automating Claude Models on Google Cloud (Anthropic managed)**

*Two infrastructure engineers are scoping setup scripts.*

**Ines:** I planned to store an Admin API key and script the whole setup.

**Tomas:** That key won't work on this platform, and most Admin API endpoints aren't offered. Workspaces are managed in the Claude Console.

**Ines:** What about the customer-managed encryption key, the CMEK? Can I script that?

**Tomas:** Registering, verifying and attaching it all happen in the Console too. You may be thinking of Claude Platform on AWS, where the external-key endpoints work and the Console is an alternative. AWS has no validate endpoint, though. A key there is validated when it's attached to a workspace.

**Ines:** So what is left for code on Google Cloud?

**Tomas:** Reporting. You get `GET /v1/organizations/analytics/usage` and `GET /v1/organizations/analytics/cost`, which are in beta, and the legacy `GET /v1/organizations/usage_report/messages`.

**Ines:** Finance's old job calls `GET /v1/organizations/cost_report`.

**Tomas:** The legacy cost report doesn't exist here. Move the job to the analytics cost endpoint. With curl, send `anthropic-beta: analytics-usage-cost-2026-08-24` on every request.

**Ines:** How does it authenticate without an admin key?

**Tomas:** With Google Cloud credentials, against the organization-level base URL. The analytics permissions are `usageAnalytics.list` for usage and `costAnalytics.list` for cost. Among the predefined roles, `roles/claude.admin` is the only one that grants what these endpoints need.

**Ines:** Then the plan has two lists: Console steps for workspaces and keys, and a scripted job for usage and cost.